Customer A's uploaded Agent Skills must be unreachable by customer B: on Claude's Skills API, that kind of hard isolation comes from creating a separate workspace for every tenant. Deployments on Claude Models on Google Cloud (Anthropic managed) or Claude Platform on AWS have a step to complete first, which is checking the access model, since the provider's IAM decides who reaches a workspace. The design follows from where the isolation boundary for custom Skills lies, namely at the workspace.